**Worked example: from description to first call with Vapi MCP**

Suppose a Vapi account holder wants a voice AI agent that phones customers to confirm appointments. The Vapi MCP connector, found in the Claude marketplace, gives Claude a capability for each stage of that job. One possible order follows.

**1. Consult Vapi's guidance.** The user asks how such an agent should be built. The connector lets Claude search Vapi's documentation, which it reaches through Vapi's docs provider, and load Vapi's best-practice skills. The listing's stated aim is that Claude builds agents the way Vapi recommends. The tool list includes `ask_vapi_docs`, `get_api_schema` and `get_connection_info`.

**2. Build the assistant.** The user describes the agent, and Claude can create it as a Vapi assistant with a prompt, a voice, a model and a first message. The assistant tools include `create_assistant`, `get_assistant` and `list_assistants`. Claude can also update the assistant later, for instance if the user wants a different first message.

**3. Test before going live.** Claude can create simulations, run them against the agent and review the results, so the user sees how the agent performed before it goes live.

**4. Place a call.** Once satisfied, the user asks for an outbound call from the agent. Starting such calls is one of the connector's capabilities, and its call tools include `create_call`.

**5. Review what happened.** Claude can list calls and read their transcripts, summaries and outcomes. The tools `list_calls` and `get_call` belong to this part of the connector.